**Answers to my graph questions are only a few paragraphs, so a small token limit should be plenty, right? And which model handles that call in the Cookbook?**

Size the limit for more than the visible answer. The `ask()` function in the Claude Cookbook knowledge graph guide sets `max_tokens=4096` because that leaves room for adaptive thinking before the answer. It calls the Messages API through the Python SDK with `claude-sonnet-5-5`, stored in the constant `SYNTHESIS_MODEL`:

```python
SYNTHESIS_MODEL = "claude-sonnet-5-5"

response = client.messages.create(
    model=SYNTHESIS_MODEL,
    max_tokens=4096,
    messages=[{"role": "user", "content": prompt}],
)
```

`client` is an `anthropic.Anthropic()` instance. The request holds a single user message, and `prompt` is either the bare question or the question together with the serialized graph triples.